The content moderation cost estimate that Anthropic gives for Claude converts post volume into tokens in two steps. On the input side, a social media platform receives 1 billion posts per month at 100 characters each, or 100B characters, which becomes 28.6B input tokens at an assumed 1 token per 3.5 characters. On the output side, 3% of messages are flagged and each flagged message produces 50 output tokens, for 1.5B output tokens. These numbers rest on Anthropic's batch processing prompt for moderation, and real costs might differ.